**Three bids that cannot be compared**

Supplier A offers $4.10 per piece with tooling included. Supplier B quotes $3,180 per lot of 1,000 with tooling separate at $8,500. Supplier C gives $3.85/pc at 1,000 and $3.40 at 5,000, tooling amortized over the first order, freight collect. Putting these on one basis costs the buyer an afternoon and some guesswork, so the result is partly a reconstruction. This example comes from the bid-comparability reference in Claude for Manufacturing's supplier-quote-request skill, whose remedy is to specify the response format in advance so that the comparison is honest.